Tomasz, a physicist, has spent years assembling simulation tools on his Linux desktop, and he wants Claude to use them rather than start from a blank environment in the cloud.

Claude Science does this on Linux through one switch. In the Claude desktop app, he goes to **Science** in the sidebar and turns on **Let Claude Science run code on this computer** under **Your computer**. On Linux, this runs code directly on the computer inside a sandbox, which limits the files and sites that code can reach. Code can use his installed software, but his files are less protected than they would be in a virtual machine.

Two versions matter: desktop app 19.28495 or later, and Linux kernel 5.14 or later. If Tomasz is on a Team or Enterprise plan, an Owner must allow the feature first.